A chat client that runs tools for Claude needs a stopping rule, since a response to tool results can request further tools. The Kotlin tutorial client for the Model Context Protocol (MCP) has two exits. The normal one is an answer with no `tool_use` blocks, the blocks that request tool calls. The other is a fixed number of turns, after which the client halts and prints a `[Stopped after ... tool-use turns]` notice if tools were still being requested. That limit is `MAX_TOOL_TURNS`, and it should not be removed.

```kotlin
repeat(MAX_TOOL_TURNS) {
    // collect tool_use blocks from the response into toolUses
    if (toolUses.isEmpty()) return finalText.joinToString("\n")
    // run the tools, send the results, get the next response
}
```